The formatting standards in Task 2 (Financial Modeling) of Anthropic's initiating-coverage skill list six requirements for the Excel model. It needs professional borders and shading, clear section headers, and grouped rows for collapsibility. Key inputs and outputs get named ranges. Formulas contain no hardcoded numbers, with an exception for constants like 12 months. Units must be clear, for example $ thousands or $ millions.